**Q: What does the overall life of a Zoom Video SDK app on iOS look like, start to finish?**

The partner-built Zoom plugin in Anthropic's knowledge-work-plugins GitHub repository answers this in the iOS Lifecycle Workflow page of its Video SDK skill. That page breaks the lifecycle into seven stages that run in order:

1. Request token
2. SDK init
3. Register delegates
4. Join session
5. Start/stop local media
6. Render remote state from events
7. Leave and cleanup

The first three stages are setup work that happens before the app joins. Stages five and six cover the time spent inside the session, and the last one closes it out.